Finding a vulnerability in Model Context Protocol (MCP) software does not by itself trigger contact with the Linux Foundation steward. When nothing shows that the flaw has been exploited, the reporter files a private advisory and the maintainers coordinate the fix and advisory across affected SDKs. MCP policy states that such a vulnerability is not an EU Cyber Resilience Act (CRA) escalation event.